Conflicting credentials fail more broadly in v2 of the `anthropic` Python package for the Claude API than in v1. The older release objected only when two of `credentials`, `config` and `profile` appeared together, and it used `TypeError`. Version 2 extends the check to `api_key` and `auth_token`, so `Anthropic(api_key=key, auth_token=token)` is rejected. The check covers the constructor and any one call to `copy()` or `with_options()`, and it ignores `None` values. The exception for two or more credentials is now `ValueError`.